Moving from an annual Claude Pro plan to a Claude Max plan can produce an account credit. The condition is that the balance remaining on the annual Pro plan is greater than the price of the Max plan. In that case the subscriber receives a credit to their account for the remaining balance, and it is applied to future subscription costs.